**Blank areas a Claude Code mod can fill**

Some areas of the Claude Code interface show nothing unless a mod, a plugin with hook code, draws there with a `ui.render` hook. An author adding new content, as opposed to altering what Claude Code already draws, has a pane to use (the `Pane` render site), a band above the prompt (`AbovePrompt`), and a space beside the prompt (`BesidePrompt`, which requires v2.1.331 or later plus fullscreen rendering in the terminal). One more option is a mod's own row placed in the transcript.